**Telling a quiet stream from a dead one in MCP**

A long-lived request that carries no traffic may be idle or may have died, and distinguishing the two is a transport concern. In the Model Context Protocol (MCP), `subscriptions/listen` and other long-lived requests share that problem with event streams. For this reason SEP-3415, the Final Events Extension proposal created 2026-10-05, asks whether liveness should move into the core protocol and leaves the answer open. Should core MCP gain a keepalive with a negotiated interval, Events would defer to it, and `notifications/events/heartbeat` would be kept just for moving the cursor forward in quiet periods, at a much lower frequency.